**`forkSession` with a session store**

`forkSession({ sessionStore })` in the TypeScript Claude Agent SDK creates a fork by transforming a transcript, not by copying its bytes. It reads the original session's entries from the `SessionStore` (the adapter that mirrors transcripts to your backend), rewrites every `sessionId` field, remaps the message UUIDs, and appends the transformed entries under a new key. The SDK does not take an adapter-level copy or `CopyObject` shortcut, since the resulting transcript would still reference the old session ID.